Consider four requests a developer might make of Claude: track down a logic issue or syntax error and fix it; make a module better structured, easier to read and better performing with targeted edits; write a README, docstrings or comments; and build unit tests after analyzing how the code is implemented. These are debugging, refactoring, documentation generation and test creation. All four are example jobs for one Claude Platform feature, the text editor tool, which lets Claude view and modify text files.